**Knowledge-wiki quickstart: platform requirements**

The knowledge-wiki quickstart, found at `managed-agents/knowledge-wiki` in the anthropics/claude-quickstarts GitHub repository, reads a set of documents once into a markdown wiki and then answers questions from it. Everything in it runs on Claude Managed Agents, which is in beta, and it uses four parts of that platform: memory stores, agents, sessions and dynamic workflows. Its setup file, skill.md, says Managed Agents is enabled by default for API organizations and that the SDK sends the beta headers itself. Python 3.11 or later is required.